**The `assets/` directory of a skill**

`assets/` is the optional directory in a Claude skill for files that are not intended to be loaded into context but are used within the output Claude produces. The skill-creator guide in the plugin-dev plugin (anthropics/claude-plugins-official) lists templates, images, icons, boilerplate code, fonts and sample documents that get copied or modified. The arrangement separates output resources from documentation and enables Claude to use files without loading them into context. Two of the guide's examples are:

```
assets/logo.png      (brand assets)
assets/slides.pptx   (PowerPoint templates)
```